Claude Security, Anthropic's vulnerability scanning product, uses different models depending on where it runs. Scans powered by Claude Mythos 5.1 are only available in the Claude Security app on Claude.ai. The Claude Security plugin for Claude Code, which is in beta, only uses the models available in the user's Claude Code account.